**I figured the CVP ban on static API keys was only about backend services. Can a person still use one for Claude Code?**

The ban covers interactive use as well. For customers who reach the model through Anthropic's first-party API and Console, the Cyber Verification Program (CVP) does not permit static or long-lived API keys, and that includes interactive access to Claude Console, Claude for Enterprise, Claude Code, and other Anthropic application surfaces. Approved Users and workloads must instead authenticate with short-lived credentials from the platform's native identity service. Under Red Team Access the rule applies with no grace period stated. Under Defense Access it must be met by the Cutoff Date of December 15, 2026, and until that date API keys are permitted only under strict interim handling conditions.